Judging a feature idea gets easier once people can click through it instead of imagining it. A product team that wants this can write out the feature in a chat and have Claude produce a working prototype for colleagues to open and try; this capability is called Claude Design. If the team has given Claude its design system (its stored colors, type and components), the screens are made from the actual buttons and forms that the product already uses.